The `aiohttp` extra of the Anthropic Python SDK works the same way in v1 as it did in 0.x. It is installed with pip, and `DefaultAioHttpClient()` is passed as the `http_client` argument. The one difference in v1 is the dependency list: the extra no longer installs the separate `httpx_aiohttp` package, because that code now ships inside the SDK itself.

```sh
pip install anthropic[aiohttp]
```

```python
http_client=DefaultAioHttpClient()
```